**Q: I always thought `messages` could hold only `user` and `assistant` roles. A teammate says a `system` entry can go in the middle and be temporary. Who's right?**

**A:** Your teammate, provided the beta is on. The Claude API's turn-scoped system message is an entry in `messages` with the role `system` and `clear_at` set to `next_user_message`. Its instruction stays in force until the next user message and no longer. Anthropic's Python example for prompting a quiet agent turns the feature on by listing `mid-conversation-system-clear-at-2026-08-21` in `betas` on `client.beta.messages.create`:

```python
messages.append(
    {
        "role": "system",
        "content": "The user hasn't heard from you in a while: "
        "say in a few words what you're doing, then continue.",
        "clear_at": "next_user_message",
    }
)

response = client.beta.messages.create(
    model="claude-opus-5-6",
    max_tokens=16000,
    betas=["mid-conversation-system-clear-at-2026-08-21"],
    messages=messages,
)
```